When a transaction is visible on a blockchain explorer and needs to be recorded in the TRES Finance ledger, a user of Claude Code can supply its explorer URL or its transaction hash and have the on-chain data turned into a structured ledger entry. The skill that does this parsing is `tres-explorer-tx-to-ledger`, one of the skills in the TRES Finance plugin.